**Q: The manual sync in Claude Enterprise asks whether to sync members, groups, or both. I figured "members" just refreshes a list of names and is harmless. Correct?**

It does more than that. A SCIM member sync in Claude Enterprise updates your organization's record of which members are mapped to seats, seat tiers and seat roles. The seat roles are Custom, User, Admin and Owner. A member sync can affect members' login access to Claude, so it isn't harmless by default.

Before confirming, read the preview that the admin console shows, which counts the members to be added, removed or modified. The other option, group sync, updates which SCIM groups exist and who belongs to them.